Showing elapsed time to a Claude agent, combined with telling it that time matters, was measured by Anthropic on three benchmarks. On DRACO, a set of research tasks, a single Claude Opus 5.5 agent at `medium` effort took 47% less time and cost 60% less on the median task, while its average score fell 4.1 points. The effect was smaller elsewhere: the typical task ran 14% faster on HLE and 7% faster on an internal physics set, where the score dropped 3.0 points.